**An invalid `gatewayInternalNetworks` value blocks new sign-ins**

`gatewayInternalNetworks`, the Claude Code managed setting (v2.1.268 or later) listing owned public IPv4 blocks where a Claude apps gateway may run, has a strict failure mode. If any entry breaks a validation rule, or the value isn't a list of strings, Claude Code refuses new gateway sign-ins on that machine. A wrongly typed value also appears among the invalid managed settings that Claude Code reports. Try the value on one machine before deploying it.